A small studio sells a screenwriting app for macOS and iOS, and it also keeps a script-formatting job on a rented server with no identity provider. The two Claude API sign-in routes the team has read about don't match either case. `ant auth login` is for a developer's own computer, and Workload Identity Federation is for CI or a server with an identity provider.

The Claude API has further authentication methods for code that runs anywhere else. App Attest is one, and it is the method for an iOS or macOS app, so it suits the screenwriting app. A Developer API key is another, and it can serve the rented server, sent in a direct HTTP request as `Authorization: Bearer <token>`.

These methods apply to the first-party Claude API. If the studio reaches Claude through a cloud platform instead, it authenticates with that platform's own credentials.